A startup check that asks the Models API whether a model can compact, and then assumes kept turns will retain valid thinking, draws a conclusion the response does not support. Support for the append-only, thinking-preserving form of on-demand compaction (beta `compact-2026-09-04`) varies by model and platform, and it is listed under Availability at `https://platform.claude.com/docs/en/build-with-claude/compaction-thinking-blocks`. What the API reports, when read with the beta header, is on-demand compaction itself, through the field `capabilities.compaction`.